**Changing a Claude Code setting in one line**

*Do I really have to click through the settings panel whenever I want the dark theme?*

No. On its own, `/config` (alias `/settings`) opens the Settings interface in Claude Code. Give it `key=value` pairs, though, and it sets the value directly:

```
/config theme=dark
/config verbose=true
/config model=sonnet
```

To find out which keys are accepted, run `/config --help`. The direct form has one limit: it can't turn on a setting that needs your confirmation in the panel, such as `autoContinueAtUsageLimit`.